**Q: Does forcing Claude API requests to run in the US cost extra? I assumed any surcharge would hit output tokens only and cached tokens would be exempt.**

It does cost extra, and cached tokens are included. On Claude 4.6 and later models, US-only inference (`inference_geo: "us"`) is priced at 1.1x the standard rate in every token pricing category: input tokens, output tokens, cache writes, and cache reads. Global routing (`inference_geo: "global"`), which lets inference run in any available geography, is charged at standard pricing.

This Python SDK request is billed at 1.1x:

```python
import anthropic

client = anthropic.Anthropic()

response = client.messages.create(
    model="claude-opus-5-6",
    max_tokens=1024,
    inference_geo="us",
    messages=[{"role": "user", "content": "Write a haiku about caching."}],
)
print(response.usage.inference_geo)
```

The printed usage field shows where inference ran.